A travel-booking company uses Claude on Amazon Bedrock for itinerary suggestions, and its research team separately holds an Anthropic organization. Planning a move to Claude Platform on AWS, the architect has two questions: can the services stay in their current AWS regions, and can the research team's organization be reused?

Claude Platform on AWS, which Anthropic operates, is available in all AWS commercial regions. Services running in commercial regions can use it there. Bedrock availability follows the Amazon Bedrock regions list instead.

The organization can't be reused. Signing up for Claude Platform on AWS creates a new Anthropic organization, and existing organizations can't be converted. This is new for a Bedrock team, since neither `bedrock-mantle` nor `bedrock-runtime` requires an Anthropic organization. The architect should plan for the itinerary service to run under the newly created organization, separate from the research team's.